A developer building a warehouse inventory assistant wants one baseline for all of the agent's built-in file, shell and web abilities, with a few exceptions. In Claude Managed Agents, the prebuilt tools arrive as a single `agent_toolset_20260401` entry in the agent's `tools` array, and that entry has three fields.

The `type` field is required and is the string `"agent_toolset_20260401"`. The optional `default_config` applies to all tools in the set and takes the shape `{ "enabled": bool, "permission_policy": {...} }`, where the permission policy decides whether calls run, wait for approval or are evaluated by the server. The optional `configs` array holds per-tool overrides. The baseline belongs in `default_config` and the exceptions in `configs`:

```json
{
  "type": "agent_toolset_20260401",
  "default_config": { "enabled": true, "permission_policy": { "type": "auto" } },
  "configs": [
    { "name": "web_fetch", "enabled": false },
    { "name": "web_search", "enabled": false }
  ]
}
```